An on-call engineer at an insurance broker finds two log lines from an overnight job that bars a Claude integration: first a `503` with error code `block_not_recorded`, then a `404` on the retry hours later. She needs to know what state things are in.

For the Set Connector Request Block endpoint, `block_not_recorded` means that every member waiting on the directory connector was denied, but the Connector Request Block, which stops members from asking again, was not recorded. Normally, repeating `POST /v1/organizations/connector_request_blocks/{directory_connector_id}` finishes the job.

The exception is a connector that the directory has stopped showing in the meantime, in which case the repeat returns `404`. She then denies the connector's Connector Request with `block`, which sets the block instead. All of this is in the beta Connectors API, for Claude Enterprise organizations only and not those with HIPAA readiness enabled.